Of the two ways to prepare a TLS 1.2 client or proxy that lacks P-384, only one also meets a requirement announced for later. Turning on P-384 addresses the move of Anthropic's TLS (Transport Layer Security) certificates to P-384 keys. However, Anthropic said on December 18, 2026, that the Claude API will require a newer protocol version in the future, and it recommended enabling that version now. The version is TLS 1.3.